Does a Cowork scheduled task drop out of Compliance API coverage because the user built it in the unified Claude experience? It does not: a Claude Enterprise organization finds that task's cloud runs among its other cloud sessions. They remain there only until they are deleted, and a user who deletes the task also deletes the sessions of its runs, with no recovery through the API. The place to look for these runs is the remote session list.